**How a human admin should authenticate to the gateway admin API**

For a person managing spend limits on a Claude apps gateway, the preferred credential is a gateway bearer token instead of an `x-api-key` admin key. Calls made with the token audit as `oidc:<sub>`, naming the individual by their OpenID Connect user ID, and they have full access. The gateway checks the token's `groups` claim, which must contain at least one of the groups configured in `admin.admin_groups`.